A wait of as long as 30 seconds after typing the first query is not a sign that something broke. Server initialization, Claude's processing of the query and tool execution account for that time, and the replies that follow usually arrive sooner. A user of the Model Context Protocol (MCP) Kotlin tutorial client should therefore let the first request finish instead of stopping the program.